**`display_name` on Update a Vault**

`display_name` is a body parameter of the Claude API's Update a Vault endpoint (`POST /v1/vaults/{vault_id}`, Managed Agents beta). It sets an updated human-readable name for the vault, which is the store of credentials that agents use during sessions. The parameter is optional, and its type is string or null. A string value has a `minLength` of 1 and a `maxLength` of 255 characters.

```json
{"display_name": "Example vault"}
```